**Rebuilding the final message of the history in Python**

To update results that Claude has not yet replied to, a Python loop for async tools on the Claude Messages API can remove the final message and build it again:

```python
if last_results:
    messages.pop()
for result in results:
    last_results[result["tool_use_id"]] = result
messages.append({"role": "user", "content": list(last_results.values())})
```

Keying by `tool_use_id` leaves one result per call, the newest. The dict is emptied only when a response with content is stored as an `assistant` message, and after that nothing is popped. In Anthropic's example the lines above form the body of `add_results`, the clearing belongs to `add_response`, and the shared dict is `last_results`.